**Questions and answers: does the React Aria plugin for Claude fit the job?**

**A developer is building accessible UI (user interface) components with React Aria. Is there a Claude marketplace listing for that?**
Yes. The Claude marketplace on claude.com has a plugin named React Aria, and its tagline is "Build accessible UI components with React Aria."

**What does the plugin actually give Claude?**
It supplies tools for browsing the React Aria documentation. A developer deciding whether to add it is deciding whether documentation browsing for React Aria is useful to the work at hand.

**How many tools are there, and what are they called?**
There are three. Their exact names are:

```
list_react_aria_pages
get_react_aria_page_info
get_react_aria_page
```

**Are `get_react_aria_page_info` and `get_react_aria_page` the same tool?**
No. The React Aria listing shows them as separate entries, alongside `list_react_aria_pages`, which is the only one of the three whose name starts with `list`.

**Which documentation do these tools browse?**
According to the listing, the plugin "Uses the React Aria documentation content available at https://react-aria.adobe.com." Someone who wants to know what material stands behind the three tools can look at that site.

**Where is the plugin found?**
Its page is https://claude.com/marketplace/plugins/react-aria. That page shows the description, the list of three tools and an "Add to Claude" link that opens in a new tab.